**All I've got is a photo of our product and a link to its page. I assume Higgsfield AI needs more than that to make an ad, right?**

Either one works as a starting point. Higgsfield AI, the AI creative production platform listed on the Claude Marketplace, can turn a product image or a URL into video ads and social content, according to its listing. It can also make variations for different audiences and channels, so a marketing team can produce several versions of its campaign content. The listing groups these abilities under the heading "Create campaign content."